**Can I embed a login in the preview address, `user:password@host` style, in Claude Desktop's launch.json?**

No, credentials aren't accepted there. The `url` field in `.claude/launch.json` sets the address that the Claude Desktop Code tab preview opens in place of `http://localhost:<port>`, and two rules hold for every value. The scheme must be `http` or `https`, and the address must not contain a username or password. A value such as `"url": "https://localhost:8443"` satisfies both. Keep in mind too that `.claude/launch.json` is committed to your repo, so secrets don't belong in an entry's `env` field either.